# Decision Guide: Which Outbound Call Should an MCP App Widget Make?

An MCP app widget is an interactive interface rendered in an iframe inside a chat. It talks to the host that mounts it through an `App` instance from `@modelcontextprotocol/ext-apps`, here called `app`. The guidance below follows the messaging reference of the `build-mcp-app` skill in Anthropic's `mcp-server-dev` plugin.

**Should the action become a conversation turn?** Use `app.sendMessage({ role, content })`. The message shows up in chat and Claude responds to it. The role is `"user"`, since the widget speaks on the user's behalf.

```js
app.sendMessage({
  role: "user",
  content: [{ type: "text", text: "User selected order #1234" }],
});
```

**Is it state that informs Claude without deserving a chat bubble?** Use `app.updateModelContext({ content })`, which changes Claude's context silently.

```js
app.updateModelContext({
  content: [{ type: "text", text: "Currently viewing: orders from last 30 days" }],
});
```

**Does the widget only need data, with no reasoning from Claude?** Use `app.callServerTool({ name, arguments })`. It bypasses Claude, calls a tool on your MCP server directly and returns the tool result. Pagination, detail lookups and refreshes fit here.

```js
const result = await app.callServerTool({
  name: "fetch_order_details",
  arguments: { orderId: "1234" },
});
```

**Must the user go to an outside page?** Only `app.openLink({ url })` works, because the iframe sandbox blocks both `window.open()` and `<a target="_blank">`. The host opens the URL in a new browser tab. Anchors in rendered HTML need their clicks intercepted:

```js
card.querySelector("a").addEventListener("click", (e) => {
  e.preventDefault();
  app.openLink({ url: e.currentTarget.href });
});
```